**Handoff memo from the Keycloak administrator**

To: the MCP server's owner and the deployment's operator
Subject: what our realm issues for the self-hosted Claude Managed Agents deployment, and what each of you must do

Our Keycloak realm accepts the deployment's workload authorization grants and issues tokens for one MCP server. This memo describes the parts that touch your systems.

*For the MCP server's owner.* Each of your scopes exists in the realm as a client scope with the same name, added to the deployment's client as optional. **Include in token scope** is on for each one, and each has an **Audience** mapper with your server's URL in **Included Custom Audience**. I need the exact URL and scope names from you.

Do not treat possession of a token as proof of permission. Keycloak still issues a token to an agent that lacks a role, and your server's audience and scope checks are the only things that stop it.

Tell me whether your server introspects tokens, meaning that it asks Keycloak about a token it receives. If it does, I will add a second client with **Client authentication** on and **Standard Token Exchange** off. I will also give every client scope a second **Audience** mapper that names this client in **Included Client Audience**. If it doesn't introspect, neither addition is needed.

*For the deployment's operator.* List just this MCP server for the realm, using its full URL. No other server may be placed under that URL's path.